Small businesses produce 44% of U.S. GDP and employ nearly half of private-sector workers, yet most AI tools and training target large companies and venture-backed startups. That is the argument Anthropic's Lina Ochman made in "What 1,000 small business owners taught us about AI" (September 10, 2026). Getting frontier AI to small businesses and entrepreneurs on the same timeline as the Fortune 500 is, in her view, part of Anthropic's job as a public benefit corporation.